**Q: How can I tell ahead of time whether a public Claude API route will work through the AWS gateway? My colleague says anything unlisted just passes through.**

Your colleague has it backwards. Claude Platform on AWS maps each supported route to an AWS IAM action in the `aws-external-anthropic` namespace, and a public API route that is absent from those route-to-action tables isn't available on the platform. The gateway denies the request.

Admin API coverage is partial, so check those calls first. Four groups of Admin API routes are available: workspaces, external keys, telemetry destinations, and the Usage and Cost Analytics API. They live under `/v1/organizations/workspaces`, `/v1/organizations/external_keys`, `/v1/organizations/telemetry_destinations` and `/v1/organizations/analytics`. Other Admin API routes are not available.